A developer who wants a Claude Agent SDK agent to reason more deeply, or to answer sooner and spend less, is deciding on a balance between depth on one side and latency plus token cost on the other. The setting that holds this balance, in both the Python and TypeScript SDKs, is `effort`. Turning it down shrinks the number of tokens each turn of the agent loop uses, which lowers the cost. Support depends on the model: some models do not accept the effort parameter.